Chainguard's harness is the setup through which Mythos hunts for exploitable vulnerabilities in a live build of a customer's application, as described in Chainguard's Claude Marketplace listing. The work has a second stage. For vulnerabilities that prove reproducible, Chainguard builds custom remediation recommendations, meaning advice on how to fix them, with the stated aim of giving teams a path to secure code.